Picking up the newest agent configuration automatically takes nothing more than the agent's ID in Claude Managed Agents. This Python SDK call resolves to the latest version at session-creation time:

```python
session = client.beta.sessions.create(
    agent="agent_abc123",
    environment_id=environment_id,
)
```

An object reference with no version number behaves the same way. Repeatable runs, such as comparing results on a configuration that is known to work, call for the opposite: an explicit number in `{type: "agent", id, version: N}`, which pins the session to that version.